**Q: My Claude Code plugin evals take ages. How do I control the number of repeats, and can sessions run in parallel?**

Two options of `claude plugin eval` (Claude Code v2.1.269 or later) cover this.

`--runs <n>` sets how many times each case runs in each arm. By default Claude Code runs cases both with the plugin loaded and without it. Without the flag, a case uses its own `runs` value, or 3 if it has none.

`-j, --concurrency <n>` sets how many agent sessions run at once. It accepts 1 to 8 and defaults to `1`. Those concurrent sessions share your rate limit.

```bash
claude plugin eval --runs 2 -j 4
```

This example runs each case twice per arm with four sessions at a time.